# How to react to session budget and outcome evaluation webhooks in the Claude API

This procedure applies to the Claude API's beta webhooks and assumes that your Python code already holds an event data object as a dictionary.

**1. Match on `type`.** Two session events are handled here. `BetaWebhookSessionBudgetReachedEventData` has the type `"session.budget_reached"`. `BetaWebhookSessionOutcomeEvaluationEndedEventData` has the type `"session.outcome_evaluation_ended"`.

**2. Read the identifiers.** The two objects have the same fields apart from the value of `type`: `session_id`, `organization_id`, `workspace_id` and `id`. Take the session from `session_id`. The `id` field is deprecated, and the replacement is the field named for the event's resource, which for a session event is `session_id`.

```python
def handle(event_data: dict) -> None:
    kind = event_data["type"]
    if kind == "session.budget_reached":
        print("Budget reached:", event_data["session_id"], event_data["workspace_id"])
    elif kind == "session.outcome_evaluation_ended":
        print("Evaluation ended:", event_data["session_id"], event_data["workspace_id"])
```

**3. Expect identifiers only.** The budget object has no field for an amount, and the evaluation object has no field for a result. Each one tells you what happened and which session it happened to.

**4. Keep status events in their own branches.** Neither event above is one of the session status types. Those are four distinct object types:

- `BetaWebhookSessionStatusRunStartedEventData`
- `BetaWebhookSessionStatusIdledEventData`
- `BetaWebhookSessionStatusRescheduledEventData`
- `BetaWebhookSessionStatusTerminatedEventData`

An application that also tracks a run starting, or a session's status becoming idled, rescheduled or terminated, handles these four in addition to the budget and evaluation events.